The root-cause-capa skill in Claude for Manufacturing runs four pattern checks, all computed rather than judged by eye. The first is SPC drift, where SPC means statistical process control. The second is clustering by lot, shift, operator, machine and tool change. The third is correlation with a maintenance event, which depends on the time alignment having been verified. The fourth is recurrence, carried forward from the search made when the nonconformance report was created.